Did the attachment go through, and is Anthropic using the key yet? On Claude Platform these are two questions with two sources of evidence. Calls from Anthropic to your customer-managed encryption key (CMEK) appear in the cloud provider's audit log after the key has taken effect. For the attachment itself, which is permanent, look at the Claude Console when you finish confirming the workspace's key: the message is **Workspace settings updated.**